**Q: Will a long workflow run tie up my Claude Managed Agents agent until it finishes? I'd hate for it to sit frozen.**

It won't be tied up. A workflow run (beta) is the execution of a multi-agent program that the agent wrote, and the server handles that execution in the background. Meanwhile the agent that the session runs is free to carry on with other work, to end its turn, or to check on the run.

A session isn't restricted to one run at a time either, since several can be open together. For example, a run that reviews contracts and a run that revises a report draft can both be open in the same session.